Smart-thermostat firmware at one startup passes through two saved agents, a reviewer and a test writer, and an engineer decides by hand which to call. She wants a third agent to make that call.

With the Claude Managed Agents beta and the Python SDK, she creates a lead that lists both as subagents, the agents it can delegate to. Here `reviewer_agent` and `test_writer_agent` are the agents created earlier:

```python
lead_agent = client.beta.agents.create(
    name="Engineering Lead",
    model="claude-opus-5-6",
    system="You coordinate engineering work. Delegate code review to the reviewer agent and test writing to the test agent.",
    tools=[
        {"type": "agent_toolset_20260401"},
    ],
    multiagent={
        "type": "multiagent_20261001",
        "subagents": {
            "type": "enabled",
            "predefined_agents": [
                {"type": "agent", "id": reviewer_agent.id},
                {"type": "agent", "id": test_writer_agent.id},
            ],
        },
    },
)
```

Listing two agents doesn't confine the lead to them. The `multiagent_20261001` type also enables inline agents (unsaved ones the lead defines itself) and dynamic workflows (background programs that run many agents) until they are turned off. Amazon Bedrock doesn't offer this type.